A customer with negotiated discounts may find that a budgeted Claude Managed Agents session pauses while the billed amount is still under the cap. The budget ignores contracted prices and adds up consumption at public rates: $0.08/hour for session running time, $10 per 1,000 web searches, and each served model's list price for tokens. That sum, which decides when the cap is reached, is the session's list cost.